# Shortcuts the supplier-quote-request Skill Declines

Claude for Manufacturing's `supplier-quote-request` skill prepares supplier requests for quote (RFQs) and compares the bids that come back. In several situations a convenient shortcut exists, and the skill prescribes a different action. The table sets the two side by side.

| Situation | Shortcut declined | Prescribed action |
|---|---|---|
| Usage history is stale, or the export has not refreshed | Presenting an old demand picture as current | State the window and its as-of date |
| Purchase-order history is unavailable | Sourcing blind to what is paid today | Say there is no current price for comparison |
| The standard clause set from `onboarding` is missing | Assembling a plausible list from what plants usually require | List the clauses on the current part record and flag the whole set as unverified |
| Quality clauses vary by customer program on one part | Merging them into one list | Surface the variation |
| Bids come in two currencies | Converting and ranking them | Apply no conversion and no ranking against each other |
| The buyer wants to share a competitor's bid with a supplier | Putting it in the chase email | Draft the chase without it and say why |

Two rows come with stated reasons. Merging clauses is rejected because it "fails in both directions." Sharing a competitor's bid is rejected because the skill treats it as the same leak as disclosing the incumbent's price.

One gap does get filled with a substitute. If the plant's own RFQ template cannot be had, the skill falls back on a neutral package structure that covers every section, and it adds a flag saying the controlled template was unavailable.